**Loading session events into a YAML-reading tool**

If a tool reads YAML and needs every event of a Claude API session (a beta resource), the events should arrive as one well-formed list. The `ant` CLI delivers that for list items and for stream events alike when given `--format yaml`.

```bash
ant beta:sessions:events list --session-id session_01... --format yaml > events.yaml
```

One flag alters this. With `--raw-output` also present, any strings that `--transform` selects are written as plain lines, not as entries of a YAML list.